A new infrastructure lead, Hana, is drawing up an inventory of her company's Anthropic Workspaces and wants a column for where the data kept by Anthropic's safeguards systems ends up. The `anthropic_beta_workspaces` data source in the Anthropic Terraform provider (public beta) reports this for every Workspace it returns, under `items.inference_data_privacy.safeguards_storage`. That read-only attribute shows where the data Anthropic's safeguards systems retain for the Workspace goes, and it has three nested attributes: `external`, `internal` and `none`.

She adds `efs-2026-10-01` to `betas`, since Terraform reads `inference_data_privacy` only then. `safeguards_storage` is included even if an organization doesn't have External Storage enabled. One Workspace's storage was changed that morning, so Hana marks its row with a caution: a recent change may not have taken effect yet.